**Q: What habits make a threat model more useful to a vulnerability-scanning agent?**

Anthropic's guide "Using LLMs to secure source code" (May 27, 2026) lists three practices. First, consider your dependencies' security policies directly instead of rebuilding a policy from scratch. Many open-source projects publish one, such as vLLM's `security.md`, SQLite's "Defense Against the Dark Arts" and ImageMagick's security policy. Second, name what is trusted: if you trust config files or authenticated clients, document that, because such assumptions help separate non-exploitable bugs from actual exploits. Third, keep a `THREAT_MODEL.md` file in the repo and update it as the code changes. The discovery agent, which searches the code for vulnerabilities, can then read it before searching and skip known non-issues.